**Claude Code sign-in under an organization's AI use policy**

Claude Code falls under an organization's AI use policy when developers sign in to it with the organization's Claude account. On both Claude Team and Enterprise plans, admins should have any staff who use Claude Code log in this way, so the policy covers developers as well as chat. IT can go further and use Claude Code managed settings to restrict logins to the organization.